Tool calls, truncation, a full context window, paused turns and refusals each need different treatment, so code that receives a Claude Messages API response should always find out which one occurred. In Python, `match response.stop_reason:` does the routing, with cases for `"tool_use"`, `"max_tokens"`, `"model_context_window_exceeded"`, `"pause_turn"` and `"refusal"`. A final `case _:` covers `end_turn` and other values by returning the first text block, or an empty string when none exists:

```python
next((block.text for block in response.content if block.type == "text"), "")
```

The field behind all of this branching is `stop_reason`.